**Reaching Bedrock from a gateway without static AWS keys**

Role-based credentials are preferred over static keys: IRSA when running on EKS, a task role on ECS, or an instance profile on EC2. The AWS default credential chain covers those roles, along with environment variables and `~/.aws`. Leaving the authentication object empty is what selects that chain, as in this Amazon Bedrock entry from the `gateway.yaml` of Claude Code's Claude apps gateway:

```yaml
upstreams:
  - provider: bedrock
    region: us-east-1
    auth: {}   # empty: AWS default credential chain
```